**Q: I assumed memory-management in Anthropic's productivity plugin is flagged as something users invoke themselves. Is that how its SKILL.md marks it?**

No, the flag says the opposite. The frontmatter (the metadata block at the top of the file) of `productivity/skills/memory-management/SKILL.md` in the anthropics/knowledge-work-plugins repository sets `user-invocable` to `false`. These are the relevant lines, with the description left out:

```yaml
name: memory-management
user-invocable: false
```

The commands that the productivity plugin's README lists are `/start`, which initializes tasks and memory and opens the dashboard, `/update` and `/update --comprehensive`. The memory-management skill itself contains instructions for how Claude should store and look up workplace shorthand, people and projects in `CLAUDE.md` and the `memory/` directory.